**Okta is asking for a redirect URI. What do I put in for Claude apps gateway?**

For the AWS example deployment of Claude apps gateway, create the Okta app as an OIDC (OpenID Connect) web application and set its redirect URI to:

```
https://<gateway-host>/oauth/callback
```

Replace `<gateway-host>` with the gateway's hostname. The scheme is `https` and the path is exactly `/oauth/callback`. The Okta application is a prerequisite, so have it in place before you begin provisioning the AWS resources. Okta is the example identity provider; any OIDC-compliant one works, and the gateway's Identity provider setup guidance has the details for each provider.